**My tool descriptions for Claude are one-liners like "gets time." How much should I really write?**

Aim for 3 to 4 sentences. The Claude with Amazon Bedrock course gives that length for the description in a tool's JSON Schema, the specification that describes your function to Claude. Those sentences should explain three things: what the tool does, when to use it, and what it returns.

"Gets time" hints at the first and skips the other two. For a current date and time tool, you would say that it gets the current date and time, that it's for cases where the exact time is needed, and that it returns a timestamp in the requested format.

Parameters need detailed descriptions too, so an argument such as `date_format` should get its own explanation.